Python code on App Engine or GCE can authenticate to the Claude API as its attached Google service account. It needs a no-argument function that returns a Google identity token, plus the rule, organization, service account and workspace IDs from environment variables. The Anthropic Python SDK bundles these Workload Identity Federation inputs in `WorkloadIdentityCredentials`, passed as `credentials`.

```python
import os
import anthropic
import google.auth.transport.requests
import google.oauth2.id_token
from anthropic import WorkloadIdentityCredentials

AUDIENCE = "https://api.anthropic.com"


def fetch_google_identity_token() -> str:
    request = google.auth.transport.requests.Request()
    return google.oauth2.id_token.fetch_id_token(request, AUDIENCE)


credentials = WorkloadIdentityCredentials(
    identity_token_provider=fetch_google_identity_token,
    federation_rule_id=os.environ["ANTHROPIC_FEDERATION_RULE_ID"],
    organization_id=os.environ["ANTHROPIC_ORGANIZATION_ID"],
    service_account_id=os.environ["ANTHROPIC_SERVICE_ACCOUNT_ID"],
    workspace_id=os.environ.get("ANTHROPIC_WORKSPACE_ID"),
)
client = anthropic.Anthropic(credentials=credentials)
```